Claude 3.5 Haiku and Claude 3.5 Sonnet had separate jobs at Palo Alto Networks when its case study was written. Claude 3.5 Haiku handled real-time code completion. Claude 3.5 Sonnet powered code chat in the IDE (integrated development environment) for complex tasks such as architectural explanation and complex code generation. The case study says that having development, explanation and debugging tools inside the IDE helps developers stay in a flow state and reduces context switching.